**Every time I pick a model with `/model` in Claude Code, it's gone in my next session. I see "applies on restart" too. What's resetting it?**

Your Claude Enterprise admin has likely set the organization default model to override user selection. With override on, that default beats the `model` value in user, project, and local settings. Your `/model` choice holds for the current session, and new sessions return to the organization default. When your pick differs, `/model` shows:

```
Your organization's default (<model>) applies on restart
```

Override doesn't beat everything. A new terminal session still starts on a model set by the `--model` flag, `ANTHROPIC_MODEL`, managed settings, or `--settings`. Organization defaults need Claude Code v2.1.196 or later.